A grant writer named Tobias has a project brief that Claude drafted in Cowork. Four of its five paragraphs are what he wanted, but the one on timelines reads too formally. He wants that paragraph rewritten and the other four kept as they are.

Claude's Artifacts feature lets him edit the draft in place. The brief is open in the side panel next to the conversation. Tobias highlights the timeline passage, and in the one-line edit bar above it he types the change he wants, such as a plainer tone. Claude changes that spot and leaves the parts he liked alone.

The same two steps apply to drafts Claude writes in chat: select the passage, then say what should change. Anthropic's changelog titles the feature "Highlight part of a draft and Claude edits it right there".